**Showing progress while Claude Opus 5.6 thinks**

*Users of my chat app stare at a spinner while Claude Opus 5.6 reasons. I'd love little status lines saying what it's busy with, rather than a whole summary. Is there anything built in?*

Yes, the feature is called thinking titles. Set the thinking display option like this:

```text
display: "titles"
```

With that value, Claude Opus 5.6 can stream short titles describing what it's currently working on, and your interface can show them as progress indicators.

Two conditions matter before you build on it. The titles replace the thinking summary, the output you would get with `display: "summarized"`, so they aren't an addition to it. Thinking titles are also in beta, on Claude 4 and later models.